Samira manages a mobile team that has $5,000 a month to spend on Claude through the company's Claude apps gateway. She has been dividing that sum by headcount, which leaves some engineers blocked while others barely touch their share.

A pooled budget fits better. It is one monthly limit that a whole group spends against. The administrator sets it by adding `pooled_budget` to the request that sets the group's monthly cap, on a gateway whose `gateway.yaml` has an `admin` section enabling spend limits. For $5,000 the field is:

```json
"pooled_budget": {"amount": "500000"}
```

That same request also takes the group's `scope`, `"period": "monthly"` and a separate `amount`. The two amounts mean different things. The one inside `pooled_budget` is the shared limit for the group, while the request's own `amount` stays each member's individual cap.